While modelling unit costs for a résumé-polishing service, a developer adds two placeholder rows: a penalty for each request that Claude declines, and a surcharge for sending it on to a second model. The service runs on `claude-opus-5-5` through the Claude API.

Both rows can be deleted. Claude Platform has no separate charge for refusals (declined requests) or for fallback (retrying a declined request on another model). A refusal that is billed costs what any other request costs, at the prices of the model that ran it. The retry is its own charge, at the prices of the model that receives it.

So the model needs only ordinary per-token prices: Claude Opus 5.5's for a billed refusal, and the fallback model's for the retry. Some refusals are not billed at all, depending on timing and category.